**Besides the sweep log, what are the other results files in the Claude Cookbooks latency cookbook?**

Three more logs accompany the desk_agent eval. `results/baseline.jsonl` records the baseline run without caching, so its `caching` field reads `"off"`, and it uses the same fields as `results/sweep.jsonl`. `results/examples.jsonl` contains three of those baseline tasks in the shape that `baseline_task()` returns. `results/race.jsonl` is the final run behind "Putting it all together". That run followed the same loop rules, but its seconds were measured by the authors' own client and include the network; its extra fields are described in `results/README.md`.